**I replayed production transcripts in my test setup, which uses an unrelated account, and Claude Mythos 5.2 seemed to have lost its earlier reasoning. The JSON is byte-identical. Why?**

The account is what changed. The API drops Claude Mythos 5.2 thinking blocks, the stored reasoning from earlier turns, when another account produced them. Sending the blocks back unmodified doesn't help if the replaying account is unrelated to the original one.

Replay each stored conversation through the account that produced it, or through an account linked to that one. If your archive mixes conversations from several accounts, route each one by its origin. The same rule applies to Claude Fable 5.2 thinking blocks.